A spreadsheet going to a client as a final deliverable needs a person to review it, and a calculation that is critical to an audit needs to be verified, when Claude helped produce either one inside Excel. Skipping those checks falls under the uses that are not recommended for Claude for Excel, the Excel add-in that Anthropic makes generally available on Pro, Max, Team, and Enterprise plans.